**Content a `compaction` block can't carry**

The `compaction` block is the signed text summary returned by on-demand compaction, a Claude Messages API beta that uses the `compact-2026-09-04` header. It replaces the messages it summarizes, and four kinds of content inside those messages are gone once it does: images, documents, `container_upload` blocks, and fetched URLs. Anything of that kind that a later turn still needs must be restated or re-uploaded by the application.